Adjusting the ledger after a reconciliation takes a human's approval, and that approval happens outside the agent. As Anthropic's README puts it, "none of this writes to a system of record." The statement covers the GL Reconciler managed-agent template in the GitHub repository anthropics/financial-services, whose output is an exception report on general ledger and subledger breaks.